# Pull request: retire the legacy invoice tool and audit fallbacks

**Scope.** The billing agent calls the Claude Messages API with async tools, so its requests carry the wait tool (which Claude calls to wait for unfinished calls), running results (a call is still in progress), and late results (sent afterwards for such a call).

**Change 1: stop calls to `legacy_invoice`.** The code takes one of two paths, chosen by model.

- Where the model has mid-conversation tool changes, which are in beta, the custom tool's definition stays and a `tool_removal` block withdraws it.
- Where the model lacks that feature, each further call to the tool gets a `failed` result that says the tool is no longer available.

**Change 2: protect the wait tool.** The first draft withdrew a whole group of tools, and the wait tool was in that group. A request with a running result or a late result needs the wait tool to be available after its last message, or it returns a 400 error. The group no longer includes it.

**Change 3: fallback list.** One model in our `fallbacks` list doesn't support async tools. Listing such a model makes any request with the wait tool, a running result, or a late result return a 400 error. We now send `fallbacks: "default"`, where the API skips fallback models without that support.

**Change 4: client-side retry.** The model that our own code falls back to has to support async tools as well, so the retry target was checked.

**For reviewers.** With `"default"`, skipping can leave no fallback model for a refusal's category. The refusal then stands, so the UI keeps its refusal handling.